In every deployment manifest of a concert-ticket support bot on Azure Kubernetes Service (AKS), someone typed the Azure identity's client ID as a hand-written environment variable so that the pods could sign in and call Claude. Entra Workload Identity, the AKS route to the Claude API through Workload Identity Federation (WIF), takes that value from one place instead. The Kubernetes ServiceAccount carries the annotation `azure.workload.identity/client-id`, set to the user-assigned managed identity's Client ID. The `azure-workload-identity` webhook reads the annotation and injects `AZURE_CLIENT_ID` into the pod, where the application picks it up from the environment. The pod must run as this service account and have the label `azure.workload.identity/use: "true"`.

```yaml
apiVersion: v1
kind: ServiceAccount
metadata:
  name: claude-inference
  namespace: inference
  annotations:
    azure.workload.identity/client-id: <IDENTITY_CLIENT_ID>
```